**Q: How do I give the merged Chat and Cowork experience to just one team first?**

Sort out roles before you flip the switch. In a Claude Enterprise organization, an Owner or Primary Owner turns on Chat and Cowork unified in Organization settings > Capabilities, and that gives the unified Claude experience to everyone on a built-in role. To limit access, first go to Organization settings > Roles and move the other members to a custom role that has it turned off. You can then sync role membership through SCIM to add members in waves. Mobile is the exception: admins can't yet limit access to selected roles there, but you can block mobile access through your identity provider.